An application that reuses the same Claude prompt prefix every couple of minutes stays within the default 5-minute window, and each use refreshes the cached entry at no additional cost. An application whose requests arrive 20 minutes apart falls outside that window. For gaps longer than the default allows, Claude API prompt caching offers a second option at additional cost, the 1-hour cache duration.